`body.meeting-active` is the selector on which the Zoom plugin's Meeting SDK troubleshooting guide builds its Client View fix for hiding the host app when a meeting starts. Two rules use it:

```css
body.meeting-active .your-app { display: none !important; }
body.meeting-active { background: #000 !important; }
```

The first rule hides the element with the class `your-app`, and the second turns the page background black.